**Our finance app has to send out quarterly numbers as an Excel workbook and a PDF summary. Must I write file-generation tools myself before Claude can do that over the Messages API?**

You don't need to build those tools. Anthropic offers pre-built Agent Skills for common document formats, with skill IDs that include `pptx`, `xlsx`, `pdf` and `docx`. An Agent Skill is a package of task-specific instructions and files, and Claude loads it when it is relevant to the task at hand. For your case, enable `xlsx` and `pdf` in the request's `container` parameter and add the code execution tool, since skills run through it. The workbook and the PDF are written inside the container, and the response gives you a file ID for each one to download through the Files API.